**400 error right after switching to Claude Opus 5**

*Changed the model, touched nothing else. The request still sets `budget_tokens`. Related?*

Yes. Request code that sends `budget_tokens` to Claude Opus 5 gets a 400 error.

The `prompt-audit` command of the Claude API skill in Claude Code catches this, because it reads request code as well as prompts. In Anthropic's example run of `/claude-api prompt-audit` on a support-desk project, it reported 10 findings and listed this one first:

```text
1. budget_tokens returns a 400 on Opus 5 (support_agent.py:10). This code
   does not run against its own target model. Everything else here is
   quality; this one is an outage.
```

The other findings were quality issues, while this one kept the code from running at all.